**Do I need an invitation to join the MCP Security Interest Group? I'd mostly like to listen in.**

No invitation is needed, since the Model Context Protocol (MCP) Security Interest Group is open to anyone. Join the `#security-ig` channel on the MCP Contributors Discord. Discussion runs asynchronously in that channel between calls, and the agenda for each monthly call is assembled there too. The facilitators post a call for agenda ahead of each call, and anyone can add topics to it. On listening in, note that the group is looking for contributors who will engage with proposals and help drive work forward rather than observe.